**Pre-launch network checklist for `closed` sandboxes**

*Short version please: self-hosted Claude Managed Agents, Kubernetes, `egress.mode: closed`. Which network holes do I test before real workloads?*

There are two: pings and DNS lookups.

Some network plugins let pings bypass network policies, so sandbox code can put data in a ping to any address. That leak is independent of `egress.mode`, so test for it under `gateway` and `publicInternet` too.

The DNS leak comes from any network policy that grants cluster DNS to all pods, since lookups can carry data out. In `closed` and `gateway` modes, exclude pods labeled `anthropic.com/role: sandbox` from such a policy. After both checks, review the mode's other limits in the documentation in your release's archive.